Nadia copied a colleague's Claude Code configuration when she joined a game studio. Her plan, login and API endpoint all check out, but she still can't pick up a local session from her phone.

One more requirement is worth checking. Claude Code Remote Control, which links the Claude mobile app or claude.ai/code to a session on her machine, depends on feature-flag evaluation. Setting either of these environment variables makes Remote Control unavailable:

- `CLAUDE_CODE_DISABLE_NONESSENTIAL_TRAFFIC`
- `CLAUDE_CODE_DISABLE_FEATURE_FLAGS`

To use Remote Control, Nadia must unset the variable wherever it is set. That means looking in two places: her shell environment, and the `env` block of a `settings.json` file. Since her setup was copied, she searches both for the two names, removes any entry she finds, and then runs `claude remote-control` in her project directory.